The Slash commands dialog in the Claude Code VS Code extension was improved in version 2.1.336, in the newer interface called the new look. Each command in the dialog says what it does. Two commands relate to it directly:

```
/skills
/help
```

`/skills` lists skills first, and `/help` opens the dialog.